Reviewing a pull request for a parking-garage payment app, a senior mobile developer hits a comment full of language-model vocabulary he has never used. His teammate added a Claude feature last sprint and writes as though everyone knows the words. He could guess from context, but a wrong guess would mean a wrong review.

The Claude Platform Glossary is made for this kind of lookup. It covers key terms and concepts for working with Claude, and for working with language models, so it applies whether the unfamiliar word concerns Claude itself or language models more broadly. Its address is:

```
https://platform.claude.com/docs/en/about-claude/glossary
```

He can keep that page open beside the pull request and check a term there as it comes up. The Glossary is listed among Claude Platform's learning resources, next to the Quickstarts, Courses, Claude Cookbook and use case guides.